**Side-by-side trace: same calls, different verdict**

The table follows a made-up case through two styles of agent on Claude Platform. One thinks a single time, at the start of its turn. The other uses interleaved thinking, in which Claude can reason again after each tool result. The user wants to know whether product MUG-7 will sell out before a reorder arrives.

| Step | Thinking once | Interleaved thinking |
| --- | --- | --- |
| Opening | Thinks, then calls `get_record` for MUG-7 | Same |
| First result | Stock 140; weekly sales 20, 35, 61 | Same |
| Next move | Calls `get_record` for supplier SUP-2 at once | Notes that sales are climbing and an average would be too low, then makes that call |
| Second result | Lead time of 2 weeks | Same |
| Before answering | No thinking | Reasons that 2 weeks of this growth need more than 140 units |
| Answer | Stock should last the 2 weeks | Likely to sell out in the second week |

Two things stand out in the trace. Both columns chain two tool calls, because chaining does not depend on interleaving; only the position of the thinking differs. The right-hand column also builds each step on the latest result, which is how an agent adjusts its plan to what it finds instead of following the plan that it began with.